# Questions about changing effort inside a tool-calling agent loop

An agent built on the Claude Messages API alternates between assistant turns and `user` turns that carry `tool_result` blocks. The questions below cover per-message effort, a beta feature enabled with the `mid-conversation-output-config-2026-07-01` header on supported models such as Claude Opus 5.6.

**What does the feature change?**
A `role: "system"` message with empty `content` and an `output_config.effort` value sets the effort level for later turns. The request's top-level effort value stays as it was, so the cached prompt prefix still matches and the prompt cache is kept.

**I added the message in the middle of a tool loop. Why is the old level still in use?**
A new level can only begin at a `user` turn that brings new input. A turn made up entirely of `tool_result` blocks is not new input, so the change waits. Once it begins, the level holds until a later message changes it.

**Can the new level apply to the message the user just sent?**
Yes. Place the `system` message directly after that `user` turn, and Claude's reply to it uses the new level. In any other position, such as after an `assistant` turn, the level starts at the next `user` turn with new input.

**May the agent delete the message after it has taken effect?**
No. Append it after everything already sent and leave it there on every later request. On models with preserved thinking, removing it, moving it, or inserting it earlier in the history invalidates the thinking blocks that follow it. The `prefix_mismatch_behavior` setting decides how the API handles those invalidated blocks.